QuickDesign's UGC video pipeline, a method in the QuickDesign skill for making talking-avatar videos with the QuickDesign CLI, assembles a video from multiple Seedance 2.0 R2V (reference-to-video) calls, one per segment. To keep the speaker's voice continuous, it always extracts the audio from segment 1 and passes it as `--reference-audio` to every later segment. The finished segments are then concatenated with ffmpeg using `-c copy`.